A cruise line's developer is writing a mock response so that a finance dashboard can be tested before real Claude spend flows in. The mock has to match what a Usage and Cost Analytics API cost report by claude.ai project and project tag returns (beta, header `analytics-usage-cost-2026-08-24`, Claude Enterprise only).

Rows sit in the response's `data` list. Here is one, with `group` trimmed to two of its fields:

```json
{
  "starting_at": "2026-11-01T00:00:00Z",
  "ending_at": "2026-12-01T00:00:00Z",
  "group": {
    "claude_project_id": "claude_proj_01KGp4eZNug9ri4kE35RSppq",
    "tags": {"claude_project": {"cost_code": "CC-4410"}}
  },
  "cost": {
    "currency": "USD",
    "amount": "86400.000000",
    "list_amount": "96000.000000",
    "requests": 3120
  }
}
```

`starting_at` and `ending_at` give the time range. `group` identifies the project and nests the tag value under `tags`, then `claude_project`, then the tag key. `cost` carries `currency`, `amount`, `list_amount` and `requests`. In this row both amounts are decimal strings in cents, while `requests` is a number.